**Can a dashboard just show current values, with some tiles daily and some monthly? Asking about Anthropic's metrics-review skill.**

The skill advises against both. Its dashboard design principles, part of Anthropic's product-management plugin, state that "A number without context is meaningless." A dashboard should always show three things for a metric: the current value, a comparison (the previous period, a target or a benchmark), and the direction of the trend. A tile with only today's figure falls short of that. On time periods, the metrics-review skill asks for consistency, with every metric on a given dashboard using the same period, because a mix of daily and monthly metrics creates confusion.